An on-call engineer at a research-assistant startup sends a test request to one of Claude's Covered Models through two workspaces. The one with 30-day retention answers normally, while the "Eligible customers" workspace returns a 404. She considers switching that workspace to "Standard data retention (30-day retention)" in the Claude Console so that the two match.

That is the wrong fix. A platform offering zero data retention (ZDR) on Covered Models under Legacy ZDR must not turn on 30-day retention to clear a 404 or 400 error in its "Eligible customers" workspace. A correct setup has 30-day retention on "All other customers" and not on "Eligible customers," which carries requests for customers confirmed eligible for ZDR. She should leave the setting alone, and she can take questions to her Anthropic account team.